When several computer actions are chained in one turn, each later step assumes the one before it succeeded. A loop should therefore execute them one at a time in block order, stop at the first failure, and reply to whatever is left with `is_error: true` plus the contract's `"Not executed: …"` text. Anthropic's computer-use-best-practices demo (anthropics/claude-quickstarts) offers batching for its explicit tool through `computer_batch`. The same thing is native to member calls of the hosted toolset `computer_toolset_20260801`.